Project instructions, found in `/config` in Claude Code, is where the reading of AGENTS.md can be changed. In a project that has no CLAUDE.md file, Claude Code reads AGENTS.md instead for the project's instructions, and a user who wants different behavior goes to that entry.

```
/config
```